**What is Ceviche? It showed up while I was browsing the Claude marketplace.**

Ceviche is a finance operations platform built for venture funds and fund administrators. It handles bills, approvals and allocations across funds and entities. The entry you found in the Claude marketplace is its plugin listing, which lets you ask Claude questions about your fund's bills, approvals and allocations as they are kept in Ceviche. That access is read-only, so the plugin is for looking things up and asking about the records, and it does not alter them. It is relevant if your team already keeps its fund finances in Ceviche, since you sign in with a Ceviche account to use it.